A market research firm generates lengthy reports overnight through non-streaming calls in Go. Its developer allowed 25 minutes per attempt, but the slowest reports still die around minute ten.

A second limit is responsible. The default HTTP client in the Anthropic Go SDK waits at most 10 minutes for response headers on any Claude API request, and setting `option.WithRequestTimeout()` leaves that cap in place. Waiting longer requires supplying a custom HTTP client as well, through `option.WithHTTPClient()`. A plain `&http.Client{}` will do:

```go
client := anthropic.NewClient(
	option.WithRequestTimeout(25*time.Minute),
	option.WithHTTPClient(&http.Client{}),
)
```

The first option sets the time allowed per attempt, and the second replaces the client that enforces the header wait. Even so, some networks drop idle connections, so the firm should consider moving its longest reports to `client.Messages.NewStreaming()`.